Despite its Compliance API name, `read:compliance_org_data` extends into two other APIs: an Enterprise Admin API key with it can call every Plugins API `GET` endpoint and every Connectors API `GET` endpoint (in beta). It also reads effective settings, security posture, and organization metadata, meaning names, types, roles, and groups. In Claude Enterprise, none of this access works unless the Compliance API is on.